Hoping to improve the odds on a second attempt, a screenwriting tool edits each refused request before resending it to another Claude model. It softens the prompt's wording, removes a tool, and drops earlier thinking blocks to save tokens. The developer also wants the retry billed at the reduced rate.

Those two goals conflict. The reduced rate comes from fallback credit, in beta on the Claude Messages API: a refusal returns `fallback_credit_token` in `stop_details`, and a retry that sends it is billed as if the conversation had been on the new model from the start. To redeem the token, the retry must repeat the refused request's prompt, tools, and thinking blocks exactly. A token that fails returns a 400 error by default.

The tool should keep the original request, resend it to a permitted fallback model within 5 minutes, add the token, and use `fallback-credit-2026-07-01` on both calls.